# Decision Guide: When to Choose the Midnight Galaxy Theme

Midnight Galaxy is one of the themes in theme-factory, a skill in Anthropic's anthropics/skills repository on GitHub. Skills are folders of instructions, scripts and resources that Claude loads dynamically for specialized tasks. The theme's definition lives at `skills/theme-factory/themes/midnight-galaxy.md`. Three questions help in deciding whether it fits a given presentation.

**Is the subject one that the theme is recommended for?** Under the heading "Best Used For", the theme file names five settings:

- the entertainment industry
- gaming presentations
- nightlife venues
- luxury brands
- creative agencies

A pitch from a creative agency or a deck for a nightlife venue falls squarely within that list.

**Does the intended mood match?** The theme-factory skill describes Midnight Galaxy as dramatic and cosmic, with deep purples and mystical tones, and says it is meant for impactful presentations. If the presentation calls for that kind of tone, the theme is a candidate.

**Do light text and a soft accent suit the material?** Midnight Galaxy gives light highlights and text to Silver, hex code `#e6e6fa`. Its accent is Lavender, hex code `#a490c2`, which the file labels a "Soft accent color". Choosing this theme means accepting those two assignments: the words appear in Silver, and the accents appear in Lavender.